**What each inventory of claude.ai projects includes and omits**

Tagging many claude.ai projects through the beta project tag endpoints (beta header `ce-project-tags-2026-10-09`) starts with a list of IDs. Three sources supply a classic project's ID or many IDs at once, and each has its own rule for which projects appear.

The first rule is spend. **Export CSV**, on the spend by project or tag page under **Organization settings** in claude.ai, includes classic projects and projects in the new projects experience, provided they had spend in the chosen period. That period reaches back at most 30 days. The person exporting needs a role that can view spend by project, and grouping by project produces the **Project ID** column. Names can be missing: a project that isn't open to the whole organization is labeled **Private project**.

The second rule is activity. In the Claude Enterprise Analytics API, Get Chat Project Usage lists classic projects with chat activity in the requested period, and `GET /v1/organizations/analytics/projects` lists projects in the new experience with activity in that period. The ID arrives as `project_id`. Access depends on the Analytics API being turned on and on the `read:analytics` scope.

The third source filters by neither spend nor activity. List projects in the Compliance API returns every project, with its ID in `id`, including projects nobody has used and classic projects that were deleted. It requires the Compliance API to be turned on and the `read:compliance_user_data` scope. Because a key with that scope can read all of the organization's chats, files, and projects, it should be separate from the key that sets tags.

A project that was created but never used therefore shows up in List projects, while the spend export and the analytics calls omit it.